**Fast mode pricing within server-side fallback**

Fast mode pricing governs every attempt that runs in fast mode during server-side fallback, the beta Claude API feature that retries a refused request on another model. Speed can be set for an individual fallback model. Putting this setting on the model's entry in `fallbacks` runs that attempt at standard speed and standard prices:

```json
"speed": null
```

The setting acts on the entry that carries it, so it is a per-attempt way to control spend.